Amazon Bedrock and Claude Models on Google Cloud (Google managed) decide for themselves when Claude models are deprecated and retired. Anthropic's published model statuses and dates describe four other platforms:

- the Claude API
- Claude Platform on AWS
- Claude Models on Google Cloud (Anthropic managed)
- Microsoft Foundry

A date from Anthropic's list should not be assumed to hold on the two platforms that run their own schedules.